**Do excluded members still get file checks?**

*My understanding is that a role exclusion in Inference hooks only skips prompts, so uploads from those people still get screened and size-capped. Right?*

No, the exclusion reaches files as well. Inference hooks, a Claude Enterprise feature, send content to your AI security server for an allow or deny verdict, and the beta **Check files** setting extends that to uploaded files. When **Check files** is on and a member is left out of inspection by a role exclusion, that member's files are not checked, and your organization's file size limit does not apply to them.

A member counts as left out when they are set to **Custom roles** and assigned an excluded role. If you want someone's uploads checked, they must not meet both conditions.